**Turning color off, or on, for one `ant` command**

A terminal session shows the `ant` CLI's standard output in color by default, while output sent anywhere else is uncolored by default. Plain text in a terminal comes from adding `--no-color`, and color outside a terminal comes from adding `--color`.

```bash
ant models list --format yaml --no-color
```

If the flag seems to have no effect on a Claude API command, check for `FORCE_COLOR` in the environment, because neither `--color` nor `--no-color` overrides it. The `NO_COLOR` variable, by contrast, yields to either flag.